# Bundles in Claude Tag and the Update Bundle endpoint

In Claude Tag, a Bundle is a named set of access that Claude can use in a Slack channel or in a Slack workspace. Five kinds of access make it up: connectors, Plugins, repositories, credentials, and domains. The Claude API represents a Bundle as a `BetaClaudeTagBundle` object, and each Bundle has a string identifier that begins with `capp_`.

Two places exist for working on a Bundle, and they differ in reach. Creating a Bundle and editing it are possible in claude.ai and through the Claude API alike. Changing a Bundle's connectors is possible only in claude.ai, and the same is true of deleting the Bundle.

The beta Claude Tag organization API offers Update Bundle for editing a Bundle's text:

```
POST /v1/organizations/claude_tag/bundles/{bundle_id}
```

The `bundle_id` path parameter takes the `capp_` identifier of the Bundle being edited. The endpoint changes three things: the Bundle's name, its description, and its instructions. Connectors are not among them.

One exception narrows the endpoint further. Some Bundles are managed in claude.ai, and an Update Bundle request aimed at one of them returns HTTP 400. A request can therefore carry a valid `capp_` identifier and still be refused because of where that Bundle is managed.

Consider a Bundle that gives Claude a repository and a connector in an engineering channel. A script can rename it or rewrite its instructions with Update Bundle, provided it is not one of the Bundles managed in claude.ai. Swapping the connector for another one, or removing the Bundle altogether, takes a visit to claude.ai.